Elevator technicians are served by six software teams at a lift maintenance company, and each team wants Claude to work with its own code from Slack. A developer has started sketching a browser automation script that would click through admin screens whenever a team's repositories change.

That script isn't needed. The Claude Tag API lets the company's own systems read and replace the GitHub repositories of a Claude Tag Bundle, which gives Claude repository access wherever it is attached in Slack. In the Python SDK, `client.beta.organization.claude_tag.bundles.repositories` offers `retrieve` to read a Bundle's write access and read-only lists and `update` to replace them.

Two conditions matter before the developer commits to this design. The Claude Tag API is in beta, under the beta header `experimental-claude-tag-2026-10-21`. It is also available to Claude Enterprise organizations only, so the company must be one.